**Claude answered without any science plugin**

An answer that skips your installed plugins isn't unusual, because the choice of when to call on them belongs to Claude. You can steer that choice. Write the request so that it mentions the feature by name: "Use Claude Science to compare these two groups." With the **Claude Science** plugin added, make the request in a fresh chat. Timing matters for one option: when the **+** menu in the message box offers **Science**, pick it ahead of the chat's first message. Claude Science is in beta.